**`@anthropic-ai/sdk/resources/beta` and `execute` overrides**

`@anthropic-ai/sdk/resources/beta` is the Claude TypeScript SDK module that exports the two argument types for an `execute` override on the beta computer toolset class, `BetaAbstractComputerToolset20260801`. The override's `name` argument is a `BetaComputerMemberName`, and its `input` argument is a `BetaComputerMemberInput`. An `execute` override also counts as implementing `type`, `key`, and `hold_key`, so pass `confirm` or turn those tools off with `configs`.

```typescript
import type {
  BetaComputerMemberInput,
  BetaComputerMemberName
} from "@anthropic-ai/sdk/resources/beta";
```